High-Growth Tech/SaaS is one of the common model types given special considerations in Task 2 (Financial Modeling) of the initiating-coverage skill in Anthropic's anthropics/financial-services repository. For these companies the model should focus on ARR (annual recurring revenue) growth and net retention and be built by product line and geography. It should also consider heavy R&D and S&M (sales and marketing) spend, the timeline of the path to profitability, and unit economics, expressed as LTV/CAC (lifetime value against customer acquisition cost).